**Removing IAM roles: tool and timing**

Removing a bucket's IAM roles is how you revoke Anthropic's access to a customer-owned Amazon S3 bucket in Enterprise Frontier Safeguards (EFS), currently in beta. Use the tool that created the roles, whether CloudFormation, Terraform, or your own tooling. With your own tooling, delete that bucket's roles. Hold off until the delete of the storage destination has finished, or until your Anthropic account team tells you to go ahead.